A penetration tester has been hired to probe a client's AI agent before launch. His usual checklist was written for web applications, and he needs a list of the ways such agents get attacked so that he can plan the engagement.

One such list appears in Anthropic's guide "Zero Trust for AI agents," published May 27, 2026. The guide describes the current threat landscape for AI agents as including five kinds of threat:

- prompt injection
- tool poisoning
- identity and privilege abuse
- memory poisoning
- supply chain attacks

Anthropic introduces these with the word "including," so the five are named examples and are not presented as a complete inventory. The tester can use them as headings in his plan, covering the agent's prompts, tools, identity and privileges, memory, and supply chain.